**How many prompt and agent hooks run at once**

A platform engineer, Lucas, has collected twenty prompt and agent hooks that all respond to the same Claude Code event. After updating, he sees that they no longer all run together, and some begin only after a wait. He asks whether the later ones are at risk of being dropped.

Claude Code 2.1.302 introduced a concurrency limit for these hooks. At most 12 prompt and agent hooks of one event run at a time, and the rest wait their turn. In Lucas's case, up to 12 of the twenty run at once while the others are queued.

The limit is stated for one event and for those two kinds of hook, prompt and agent. A setup with 12 or fewer such hooks on an event stays within it.